Teams porting a structured outputs model (a class that defines the JSON schema for Claude's response) between PHP and Ruby have to rewrite the field descriptions, since the syntax differs. On the PHP side, the text sits in an attribute above the property and travels to the API as part of the schema:

```php
#[Constrained(description: 'Distance in kilometers')]
public float $distance;
```

On the Ruby side, it trails the type:

```ruby
required :distance, Float, doc: "Distance in kilometers"
```

The names to use are the `description` argument of `#[Constrained]` in the Claude PHP SDK and the `doc:` keyword in the Claude Ruby SDK.